Version 1.65.0 is the minimum release of the Claude API Go SDK for working with uploaded files without a beta header. A team that pins an earlier release has to upgrade before it can write file code in the current style. The threshold matters because the Files API has left beta: the `files-api-2025-04-14` header found in older programs belongs to the beta period. From 1.65.0 onward, file operations in Go go through `client.Files`, with no beta header sent.